**Q: Top-level effort vs. per-message effort on the Claude Messages API: any caching difference?**

A large one. Anthropic's test of October 20, 2026 used a cached conversation of about 101,000 tokens, with the 5-minute prompt cache, a breakpoint on a 20,000-token system prompt, automatic caching, and adaptive thinking. Changing effort at the top level of the request (to `low` on Claude Fable 5.1 and Claude Sonnet 5.5, to `high` on Claude Opus 5.5 and Claude Haiku 5.5) kept only the system prompt: 20,000 tokens were read and the remaining 81,000 were written again. A per-message effort change read all 101,000 tokens and wrote none, which matched a request with no change at all. Two conversations per model gave the same result.